`access_policies` is a setting of the Claude Office add-in, documented in the claude-for-msft-365-install plugin of the anthropics/financial-services repository. Its value is a list of statements, and each statement follows this grammar:

```
statement   := { effect, action, resource? }
effect      := "allow" | "deny"
action      := <slug> | [ <slug>, ... ]
resource    := { type, identifiers: [identifier, ...], description? }
type        := "open_file" | "uploaded_file"
```

A slug is the name of an add-in feature. The `resource` part is optional. When the add-in meets an action slug it doesn't know, it skips that slug and reports it, which keeps the setting forward-compatible.